Investor reports, quarterly letters, slide decks and analyses produced in minutes, along with insights for a firm's partners that used to require days of manual work: these are the results that one Claude marketplace listing promises once investment data can be reached easily in Claude. The claim belongs to the listing for Hanover Park, the plugin that connects Claude with a user's Hanover Park data.